The top-level `system` field and mid-conversation system messages divide the work of instructing Claude in the Messages API. `system` holds what should apply from start to finish, for instance "You are a code review assistant. Be concise." A mid-conversation system message, a `role: "system"` entry in `messages` on supported models such as Claude Opus 5.6, is reserved for two cases. One is a rule that matters only later, like "From now on, every suggestion must include explicit type annotations." The other is an instruction that should be added while keeping the cached prefix valid.